The stop reason on a Claude API response is what application code should inspect first when using structured outputs, the feature that makes Claude's answer follow a JSON schema. Two events can end a response early: a refusal, or reaching the token limit. Sending a schema in `output_config.format` does not rule out either one, so the check belongs ahead of the step that parses the JSON.